Claude for Government Desktop provides two things to an agency's security team, according to Anthropic's announcement of July 7, 2026. The first is tamper-evident audit logs. The second is documentation to support the agency's ATO process. The same announcement made Claude Code and Claude Cowork available to public sector teams in the product as a public beta.